A transcript in a hillclimb eval report mixes conversation text with tool activity, and each entry has to say which kind it is. Conversation entries are marked `"system"`, `"user"` or `"assistant"` and hold markdown. A tool invocation is marked `"tool_call"` and holds its args pretty-printed, while `"tool_result"` marks the pretty-printed output.

```json
{ "role": "user", "content": "Summarize **this** ticket." }
```

The marker goes in `role` and the text goes in the `content` string, and neither may be omitted. The hillclimb state schema (v2) calls this object a `Turn`.